The ShipBob connector for Claude has eight inventory tools, arranged as four base tools and four variants. The base tools are `inventory-get-inventory`, `inventory-get-inventory-level`, `inventory-get-locations` and `inventory-get-lots`. Each one has a counterpart whose name adds the ending `-by-inventoryid`, so that `inventory-get-lots`, for example, is paired with `inventory-get-lots-by-inventoryid`. They belong to the tool list in the connector's Claude marketplace listing.